**Zoom error 4735 "Invalid refresh token"**

Error 4735, "Invalid refresh token", is what the next Zoom refresh returns when an app saved only the new access token after the previous refresh and left the old refresh token in its database. Zoom invalidates the old refresh token at each refresh, so the stale value fails. The token-lifecycle guide in the partner-built Zoom plugin (anthropics/knowledge-work-plugins) lists this as a common mistake, and its fix is to update both tokens.

```javascript
// ✅ CORRECT: Saving both tokens
const response = await refreshToken(old_refresh_token);
const { access_token, refresh_token } = response.data;

await updateUserTokens(userId, {
  access_token,
  refresh_token // MUST save new refresh token
});
```